**Q: I'm new to Anthropic's financial-services repo. Is there anything in it that lays out how an equity research initiation report should be organized?**

Yes. In the GitHub repository anthropics/financial-services, the equity-research vertical plugin contains a skill called initiating-coverage, and that skill ships a file titled "Equity Research Initiation Report Template". Its path is:

```
plugins/vertical-plugins/equity-research/skills/initiating-coverage/assets/report-template.md
```

The template describes itself as providing "the structure for creating a comprehensive equity research initiation report" and is meant to be used as a guide when constructing the final report document. It covers how the file is produced, how pages are formatted and what belongs on Page 1. The repository's README adds that its agents draft analyst work product for review by a qualified professional and do not make investment recommendations.